**Product photos to sort, quarterly tables to average**

Two kinds of attachment raise one team's Claude API bill. Large product photos are sent just to be sorted into broad categories, so they can be reduced to the size that job requires. PDF reports contain tables whose figures must be pulled out and averaged, and that work fits the Files API plus code execution. Had the job involved no extraction or calculation at all, the code execution sandbox would add tokens with no benefit and should be skipped.